**Users can connect their calendar mid-session, and caching falls apart when they do. Coincidence?**

*I only put a `list_events` tool at the front of `tools`. The messages are untouched.*

Probably not a coincidence. On the Claude API, prepending a tool to the tools array partway through a conversation is the likely cause of a broken prompt cache.

Instead of adding it later, include `list_events` in the very first request and mark it as deferred:

```json
"defer_loading": true
```

Tool search then loads it inline, and you never have to insert it into the array. Keep at least one tool non-deferred, and never defer the tool search tool itself.